A finance manager at a logistics company closes the books every month and dreads one step: explaining, line by line, why the income statement and balance sheet moved. She wants a first draft she can review instead of writing it from scratch.

The variance-commentary skill addresses this job. It belongs to the month-end-closer agent plugin in Anthropic's GitHub repository anthropics/financial-services. The skill writes flux commentary, meaning explanations of period-to-period movements, for every P&L and balance-sheet line over threshold. Each line is compared twice: the current period against the prior period, and the current period against budget. Its stated uses are the month-end close package and management reporting.

The repository's README says its agents draft work product for review by a qualified professional and do not post to a ledger, so her sign-off still comes last.